`connector_request_denied` is an error with HTTP status 400 in the Claude platform's beta Connector Requests API. It indicates that the Connector Request was denied and no member is waiting on it, so it cannot be approved. There are two remedies: enable the connector in claude.ai's settings, or remove any Connector Request Block and approve after a member asks again. Its `details` use the type `BetaConnectorRequestDeniedErrorDetails`, containing:

```
error_code: "connector_request_denied"
```